**Pinata plugin (Claude marketplace)**

The Pinata plugin is a listing in the Claude marketplace on claude.com, found at claude.com/marketplace/plugins/pinata. Pinata itself is named as the maker, and the entry carries the label "Anthropic verified". According to the listing, the plugin lets a user upload files to Pinata, share them and manage them, all from Claude.